**The Helper script field for model requests**

**Helper script** is the Enterprise Admin Console field that holds the path of a script supplying a credential or header for Claude Desktop 3P model requests. It is used together with the credential kind of the same name, **Helper script**. In a fleet that mixes macOS and Windows devices, each operating system gets its own path: the macOS path goes in **Helper script**, and the Windows path goes in **Helper script (Windows)**.